A shift supervisor opens the daily summary and there is nothing to say about machine stoppages, because no stoppage data arrived. She could easily take a blank space to mean the line ran clean. The downtime record contract in Anthropic's claude-for-manufacturing plugin addresses that misreading. When there are no downtime records at all, the `daily-production-report` skill degrades: it still produces the report, but it says that downtime data was not available. It must never render an empty downtime section, because an empty section reads as no downtime. The supervisor therefore sees a statement that the data is missing and knows the report cannot tell her whether anything stopped.